A field technician's laptop was closed for two weeks. When its monitoring agent came back, the saved position was older than anything the upstream system still kept. The server's author, Lena, wonders whether to fail the subscription in that case.

She should not. In the MCP Events extension (SEP-3415, created 2026-10-05), a gap on an `events/stream` push stream is not an error. A cursor, the opaque marker of a subscription's position, can fall outside the upstream's retention window. The server then sends a fresh `notifications/events/active` with `truncated: true` and a new cursor, and it carries on delivering events.

```json
{"jsonrpc":"2.0","method":"notifications/events/active","params":{"cursor":"historyId_99840","truncated":true,"heartbeatMs":15000,"_meta":{"io.modelcontextprotocol/subscriptionId":1}}}
```

The `truncated` flag tells the technician's client that events were skipped, and the new cursor gives it a valid position to keep.